Breaking down plugin activity or skill activity in the Claude organization Analytics API involves choosing among three dimensions: `"product"`, `"rbac_group_id"` and `"user_id"`. The same three options are available for both kinds of data. For plugins, the type listing these dimensions is `AnalyticsPluginGroupBy`, and for skills the corresponding type is `AnalyticsSkillGroupBy`.